`releaseId` is the parameter that identifies a single release in the TestDino release tools. According to the `testdino-releases` skill in the TestDino plugin, it accepts two kinds of value: the release's internal ID, or a counter-style ID. An example of the counter-style form is:

```text
MS-12
```

The skill tells Claude to use `get_release` when the user already has a specific `releaseId`, and either form of identifier counts as one.